# How to list federation rules with the Anthropic Terraform provider

The Anthropic Terraform provider, which is in public beta and may introduce breaking changes, includes a data source named `anthropic_federation_rules`. It reads federation rules and returns them in `items`, a read-only list of attributes. A federation rule accepts tokens from an issuer and mints access tokens when its conditions are met.

**1. Declare the provider.** The only official source address is `anthropics/anthropic`, and `terraform init` installs it from the Terraform Registry.

**2. Add the data source.** All three of its arguments are optional, so an empty block is valid:

```hcl
data "anthropic_federation_rules" "all" {}
```

**3. Narrow or widen the result.** Set `issuer_id` (String) to keep only the rules that reference one federation issuer. Set `max_items` (Number) to limit how many items are fetched; leaving it unset, or setting it to 0, fetches everything. Set `include_archived` (Boolean) to true to see archived rules, since it defaults to false.

```hcl
data "anthropic_federation_rules" "with_archived" {
  include_archived = true
  max_items        = 0
}
```

**4. Identify each rule.** An item's `id` is the tagged ID of the rule, its `name` is a slug chosen by an admin, and its `description` is optional free text. The item also names its issuer twice: `issuer_id` is the tagged ID of the issuer whose tokens the rule accepts, and `issuer_name` is that issuer's display name at read time.

**5. Separate out the archived rules.** With `include_archived` on, check `archived_at` on each item. If it is set, the rule is archived and rejects token exchange.